Researchers who need Claude Code, Claude Cowork, or Claude Science do not need a Premium seat to get them on the Claude Team plan for scientists, the discounted plan for verified academic and non-profit research groups. All three come with any seat, including a Standard one, though Claude Science must be enabled by an Owner or Primary Owner. The group also gets single sign-on (SSO) and central billing and administration, because each seat carries the full Claude Team feature set.